**I'm still on `claude-sonnet-4-6`. Do I need to upgrade to a 5-series model to get cache diagnostics?**

No upgrade is needed, since `claude-sonnet-4-6` is supported. Cache diagnostics, the Claude API feature for locating the cause of prompt cache misses, supports these models:

- **Sonnet:** `claude-sonnet-5-6`, `claude-sonnet-5-5`, `claude-sonnet-5`, `claude-sonnet-4-6`
- **Opus:** `claude-opus-5-6`, `claude-opus-5-5`, `claude-opus-5`, `claude-opus-4-8`, `claude-opus-4-7`, `claude-opus-4-6`, `claude-opus-4-5-20251101`
- **Haiku:** `claude-haiku-5-5`, `claude-haiku-4-5-20251001`
- **Fable:** `claude-fable-5-2`, `claude-fable-5-1`, `claude-fable-5`
- **Mythos:** `claude-mythos-5-2`, `claude-mythos-5-1`, `claude-mythos-5`, `claude-mythos-preview`

If you do switch models partway through a conversation, remember that the model is one of the four areas where cache diagnostics can report a divergence, along with the system prompt, the tools, and the message history.